Arjun wrote a `PostToolUse` hook, a handler that runs after a tool call, on the Agent tool to file away what Claude's helpers report during his team's tasks. Since an update to Claude Desktop, the hook records only that a helper began, and helpers appear less often.

Those helpers are subagents. For third-party (3P) deployments, v20.24353.0 (2027-01-05) changed how they work in tasks, except scheduled ones. Claude starts subagents only when users ask for them, and they work in the background so that Claude can answer messages meanwhile. In those tasks, a `PostToolUse` hook on the Agent tool receives the subagent's start, not its report.

Arjun's teammates should ask for subagents when they want them, and his hook can no longer rely on getting the report there.